Omar installs garage doors and had never owned a standard bid layout. The first one Claude drafted for him came out well, and he would rather not begin from a blank page next week.

The proposal-builder skill in Anthropic's Small Business plugin covers this moment. If the owner had no template and the proposal comes out well, Claude is to offer once:

```
Want me to save this layout as your standard proposal template? Next one would
start from it instead of from scratch.
```

If Omar says yes, Claude stores the layout so that later runs match. The offer depends on both conditions, and the saving depends on his agreement. The skill describes this step as "the difference between a skill that saves an evening once and one that saves an evening every week."